**Four mistaken assumptions about Managed Agents event deltas**

Event deltas are a beta feature of Claude Managed Agents that streams a live preview of a reply through `event_start` and `event_delta` events. The buffered `agent.message` that follows is the authoritative record. Several plausible beliefs about the feature are wrong.

*"Everything the agent does streams in piece by piece."* Previews are limited to assistant text, and only on the thread that the connection reads. Tool use is never previewed, and neither are tool results or MCP results.

*"I can fetch the deltas later to study how the reply unfolded."* The two preview event types live only on the open stream. Listing `GET /v1/sessions/{session_id}/events` will not return them, nor will any session thread's event history.

*"Since previews vanish, the session leaves nothing behind."* The previews are transient, but the session is stateful, and its transcript remains until you delete it. Managed Agents is not eligible for zero data retention (ZDR), apart from self-hosted Managed Agents under Legacy ZDR. That handling applies to the `/v1/agents`, `/v1/sessions`, and `/v1/environments` endpoints.

*"A display-only feature has its own compliance status."* Event deltas share the status of the product they belong to. Managed Agents is not eligible for HIPAA, and the exclusion extends to every sub-feature. The Legacy ZDR exception is stated for ZDR only; no matching exception is given for HIPAA.